**The owner's step before sessions can carry a cost code**

To let a team label standalone chats and Claude Code or Cowork sessions with a cost code, an owner opens https://claude.ai/admin-settings/tags in claude.ai and changes one setting on the tag. Choosing **Optional** works, and so does **Required**. That setting is named **Chats and sessions**. It is part of preparing for beta Usage and Cost Analytics API reports with chat and session tags, which eligible Claude Enterprise organizations can request.